**The `terminated` envelope**

A `terminated` envelope tells a webhook receiver that its subscription has ended. It is one of the control messages a server POSTs to the callback URL in the Model Context Protocol Events extension (SEP-3415, created 2026-10-05, Final). Revoked authorization is one example of a cause. After this message, the subscription does not exist on the server any more. The body holds an `error` object with `code`, `message` and `data`:

```
{"type":"terminated","error":{"code":...,"message":...,"data":...}}
```